Someone who wants to plan travel, find new destinations and weigh hotels against each other by chatting with Claude can do so with a plugin from the Claude marketplace on claude.com. That plugin is Wyndham Hotels and Resorts, whose listing carries the tagline "Book thousands of hotels." Planning and comparison take place within Claude, while the reservation itself is made directly with Wyndham Hotels & Resorts once the user moves on to it.